A general counsel hands over his team's enforcement playbook during setup of the ip-legal plugin (anthropics/claude-for-legal) and expects to be asked everything in it all over again. He also wants proof of what was actually read.

The cold-start-interview skill sets a procedure for shared documents. Claude reads each one and extracts the positions in it: approval thresholds, enforcement triggers, OSS (open source) acceptable-use and clause defaults. Then, for each question in Part 4 (enforcement posture) and Part 5 (escalation), it checks whether a document already answered it. Answered questions are not re-asked, and ambiguous ones are confirmed with him. Finally, the documents are listed under a `Seed documents reviewed` subsection of `## IP practice profile` in the practice profile, so he can see which files the skill extracted from.